**The shape of a tool function in the Claude Agent SDK for Python**

`async def my_tool(args: dict) -> dict` is the form of a custom tool function in the Claude Agent SDK for Python. The function is async and receives one dict, `args`, from which it reads its inputs, for example with `args.get("arg_name", "")`. After doing its work, it returns a dict whose `content` key holds a list with a text block.

```python
from claude_agent_sdk import tool

@tool("tool_name", "When to use this tool...", {"arg_name": str, "count": int})
async def my_tool(args: dict) -> dict:
    value = args.get("arg_name", "")
    # ... do work ...
    return {"content": [{"type": "text", "text": "result here"}]}
```